After inheriting a web project, Yuki sees a long list of slash commands in Claude Code and can't tell which came with the repository and which came from her own claude.ai account.

Claude Code labels synced skills, meaning the skills it downloads from a claude.ai account, so that their origin is visible. Running `/skills` shows which skills synced, and the menu lists them under `claude.ai sync`. The `/context` command groups synced skills under that same `claude.ai sync` label. The `/` command menu, which she sees while typing a command, marks them as coming from claude.ai. Yuki runs `/skills` and reads the `claude.ai sync` group to see what her account contributed to the session.